Sometimes the hash given to `claude plugin install --accept-command`, a flag available in Claude Code v2.1.271 or later, no longer corresponds to the install command that the marketplace's plugin now displays. The right response is to read the currently displayed command first and only then run the install again using that command's own `sha256`. In the `--json` result, Claude Code signals this mismatch by setting `shownCommand.acceptCommandMatched` to `false`.